"Deprecated" and "soft-deprecated" were both used in the Model Context Protocol specification, the first for the HTTP+SSE transport and the second for `includeContext: "thisServer"` and `"allServers"`. The two labels were folded into one state, Deprecated, and the deprecation-SEP requirements were not applied to either feature after the fact. This one-time grandfathering came from SEP-2596, created 2026-04-17. It extends to no feature deprecated after that SEP reached Final; those need the complete MCP deprecation process.